A news-summarizing service is being ported from the Claude API to Amazon Bedrock (bedrock-runtime). Its hand-written retry after a refusal has been getting a reduced caching bill, and the only beta header in its configuration is `server-side-fallback-2026-06-01`. The developer wonders whether to copy that configuration as it stands.

That line needs changing. The reduced bill is fallback credit, a beta Messages API feature that prices a retry on another model as if the conversation had begun there. The headers `server-side-fallback-2026-07-01` and `server-side-fallback-2026-06-01` enable it on the Claude API, Claude Platform on AWS, Claude Models on Google Cloud (Anthropic managed) and Microsoft Foundry. Neither is a listed fallback credit header for Amazon Bedrock, Amazon Bedrock (bedrock-runtime) or Claude Models on Google Cloud (Google managed).

For the port, the developer swaps in `fallback-credit-2026-07-01` (or `fallback-credit-2026-06-01`) and uses it on the first request as well as the retry.